As a task is being marked completed in Claude Code, a user-defined hook can run automatically, and the event for that moment is `TaskCompleted`. The earlier moment, when `TaskCreate` is in the course of creating a task, has its own event, `TaskCreated`. A hook may be a shell command, an HTTP endpoint, an MCP tool call, an LLM prompt or a subagent.